**`behavesAs` for Amazon Bedrock ARNs**

`behavesAs` identifies the Claude model behind an Amazon Bedrock ARN listed in `inferenceModels`, the model list key of Claude Desktop on 3P (third-party inference). It should be set for application-inference-profile ARNs and provisioned-throughput ARNs so that `maxEffort` and `defaultModelEffort` apply to the model. Once it is set, sessions on the ARN also assume the context window of the model that it names.